# Design note: the geometry of the Claude Cookbook zoom tool

The zoom tool in the Claude Cookbook (Python, published November 22, 2025) passes through three images: the resized copy Claude sees, the full-resolution original, and the magnified crop.

**Requests use absolute pixels.** The `ToolParam` named `"zoom"` requires the integers `x1`, `y1`, `x2` and `y2`, which give the left, top, right and bottom edges, with the origin at the top-left corner. The right edge must exceed the left, and the bottom must exceed the top. A fifth integer, `image_index`, is optional. It counts images in the conversation from 0 to choose one, and a single-image conversation omits it.

**The viewed size is computed locally.** Each model limits edge length and visual tokens, where a token is one 28x28-pixel patch. High-resolution-tier models such as `claude-fable-5` and `claude-sonnet-5` allow 2576 pixels and 4784 tokens, and the standard tier allows 1568 of each. The function `resized_size()` leaves a fitting image unchanged. Otherwise it binary-searches the long edge for the largest aspect-preserving size that satisfies both limits.

**One factor links view and original.** Since that resize keeps the aspect ratio, the handler `handle_zoom()` needs only the ratio of widths, where `view_w` is the viewed copy's width:

```python
scale = original.width / view_w
box = (round(x1 * scale), round(y1 * scale), round(x2 * scale), round(y2 * scale))
cropped = original.crop(box)
```

Cutting from the original lets the zoom use every pixel that image has.

**The crop fills the budget.** The handler then resizes the crop with LANCZOS resampling to `zoom_size(cropped.width, cropped.height)`, the largest aspect-preserving size within the limits. A larger rendering puts more patches on each label or line in the region, so details that were too small in the first view become legible to Claude.